**Asking for a direct answer, then verifying it**

A reply that must begin with "Yes" or "No" can't be forced by prefilling on `claude-opus-5-6`, since a developer-written `assistant` message at the end of `messages` gets a 400 error there. Let a `user` message close the Messages API request and state the wish in words. The same route covers any format that isn't JSON following a schema. The place for those words is the system prompt, the request's `system` field. The start of the response isn't guaranteed this way, which makes a check necessary, as in this Python snippet, where `text` holds the reply:

```python
if not text.strip().startswith(("Yes", "No")):
    raise ValueError(f"Unexpected answer: {text}")
```